`output-128k-2025-02-19` and `token-efficient-tools-2025-02-19` are beta headers that Messages API code written for Claude Opus 4.1 should stop sending once it targets Claude Opus 5.6. A third header, `interleaved-thinking-2025-05-14`, is removed in the same pass. The header `fine-grained-tool-streaming-2025-05-14` is treated differently, because it has a replacement: set `eager_input_streaming: true` on each user-defined tool that needs fine-grained streaming. Claude Opus 5.6 needs fewer headers than Claude Opus 4.1, which is why these updates are recommended.